An island-hopping planner lets Claude read timetables from four ferry operators. The developer checks each requested address against those four domains before loading it. One day an operator's old timetable link forwards to an unrelated site, and the browser loads it without complaint.

The check ran once, too early. For the Claude API's browser use tool, a domain allowlist (the set of hosts the browser may reach) belongs in two places. First, enforce it at the network layer, which restricts the hosts the browser can contact. Second, re-check it in the handler for `navigate`, the member tool that loads a URL, after redirects, so the host where the browser ended up is tested too.

Both controls are the developer's to build. The browser runs in the application's own environment, and the API doesn't filter the URLs Claude opens.